Anthropic's Swift package Claude for Foundation Models (beta) conforms Claude to the `LanguageModel` protocol of Apple's Foundation Models framework. That framework sets the boundary of what the package offers: it surfaces the Messages API capabilities that the Foundation Models provider protocol can express, and leaves out features the protocol has no representation for. Streaming, guided generation and tool calling work through `LanguageModelSession`, while stop sequences and token counting, for example, are out of reach. The package is not a general-purpose Messages API client.